**I'm putting together a timeline of our model migrations. Did Claude Sonnet 3.5 reach the cloud providers later than Anthropic's own API?**

It was announced for all three platforms on one date. On June 20, 2024, Claude Sonnet 3.5 became available across the Claude API, Amazon Bedrock, and Vertex AI. Anthropic described it at that time as its most intelligent model yet. For your timeline, keep this launch separate from October 22, 2024, when an upgraded Claude Sonnet 3.5 was announced as available on the Claude API. The June 20 date is the original release of the model.